**Recalling sessions an agent was never part of**

An agent can answer from conversations it never participated in, provided those transcripts have been consolidated into the memory store it reads. That is the claim Anthropic's "Agents that remember" workshop makes once a new Claude Managed Agents session is pointed at the store written by Dreaming, which had taken the historical transcripts as input. The workshop began with an agent that forgot everything between sessions, and its label for the change is "Goldfish → colleague."